Headstart, an AI-native software development company, has three headline results with Claude in Anthropic's customer case study about it. Software development became 10-100x faster, Claude wrote 90-97% of client code, and project timelines fell from months to weeks. The model the case study names is Claude 3.5 Sonnet, whose release led Headstart to go all-in on Claude.